An automation engineer, Ben, built a dashboard fed by a hook that fires whenever Claude updates its session checklist. The dashboard has gone quiet, although Claude is clearly still tracking its steps.

His hook matches `TodoWrite`, the Claude Code tool that manages the session task checklist. That tool is disabled by default in favor of `TaskCreate`, `TaskGet`, `TaskList` and `TaskUpdate`. Ben has two options. He can change the hook matcher to those exact tool names, or he can bring the checklist tool back with this setting:

```
CLAUDE_CODE_ENABLE_TASKS=0
```

The setting re-enables `TodoWrite` in sessions that have the task-tracking tools. Those tools are provided by default only on certain models, and on other models when you opt in.